**Q: I've heard the termination-review skill in Anthropic's employment-legal plugin won't calculate back pay on its own, even for a severance model. True?**

True. The skill tells Claude not to compute a back-pay number within the termination review, whether the figure is for severance modeling, settlement posture or an exposure estimate. The calculation is routed to Step 2a of the plugin's `wage-hour-qa` skill, which provides a regular-rate scaffold, a structured method covering the regular rate, overtime premium, liquidated damages and limitations period. The failure that this scaffold is meant to prevent is a "clean-looking wrong number".

Every back-pay number carries this tag:

```
[verify — consult wage-and-hour counsel before asserting or paying]
```